Sometimes a single Managed Agents (beta) session needs a different model, system prompt, tool list, MCP server list, or skill set than its saved agent defines. That change can be scoped to the session at creation, through the optional fields `model`, `system`, `tools`, `mcp_servers`, and `skills`. Put them in the `agent` object beside `id` (and `version`, if wanted) and set `type` to `agent_with_overrides`.

```python
agent={"type": "agent_with_overrides", "id": "agent_abc123", "model": {"id": "claude-opus-5-6", "effort": "high"}}
```